An internal enablement specialist at an insurance company notices that few colleagues use the Claude tool for decks and graphics, although the company has Claude Enterprise. He needs to work out what his next training session should fix.

Anthropic offers a diagnosis on its page for the webinar "Getting Started with Claude Design". In Anthropic's view, most teams have one of two gaps with Claude Design. Either they don't know when to use it, or they haven't done the one setup step, importing their design system, that makes every output follow their company's brand guidelines. That gives him two questions to ask each team: whether people know which tasks suit Claude Design, and whether the company's design system has been imported. The on-demand session covers both gaps, so he can assign it whichever answer he gets.